**How a rejected proposal is recorded**

What happens when a user turns down a suggested edit while hill-climbing a Claude-powered app against a fixed eval? The round goes into the history as reverted, and `change.md` keeps the user's explanation. The chance to say yes or no comes before any eval cases run, once the user has seen the diff and its single-line justification. This per-round sign-off applies in the `/claude-api hillclimb` workflow when `approve_each_round` is set.